**Q: My plan is to hand Safety Cases access to every workspace owner, since each would only see their own workspace. Sound right?**

That assumption doesn't hold. Access to the beta Safety Cases API is broad, so keep the group that has it small.

- **Claude Platform on AWS:** The Safety Case IAM actions cover every workspace. Limit which principals get them.
- **Claude Models on Google Cloud (Anthropic managed):** The Safety Case IAM permissions also cover every workspace. Grant them sparingly.
- **Claude Platform:** Each Console Admin API key created while the API is available to your organization gets access to it, apart from a test organization's keys. Restrict who can create and hold these keys, and delete the ones that you don't need.